The saved searches at a tourism board have piled up over several campaigns, and Amara, the board's marketing analyst, has been asked to tidy them. She wants to know which operations she could reach from Claude: seeing what exists, opening one, changing it, adding a new one, removing an old one.

The Meltwater MCP server, listed as a plugin on the Claude marketplace, includes managing saved searches among its abilities and has six tools whose names start with `listening_`:

```
listening_create_search
listening_delete_search
listening_get_search
listening_list_filter_sets
listening_list_searches
listening_update_search
```

Five of the names refer to searches, with the verbs create, delete, get, list and update, which match the operations on Amara's list. The sixth, `listening_list_filter_sets`, refers to filter sets instead. Using these Meltwater tools requires an active Meltwater subscription.